# Decision guide: setup path, provider and token for Claude Code on GitLab

Three choices shape an installation of Claude Code for GitLab CI/CD, which is in beta.

## Quick setup or manual setup?

Choose the quick setup to get running fast. You add one Claude job to `.gitlab-ci.yml` and save `ANTHROPIC_API_KEY` under **Settings** → **CI/CD** → **Variables**, masked and, as needed, protected.

Choose the manual setup for production, where it is the recommended path. It also suits teams that want tighter control or need an enterprise provider. Its first step is configuring provider access.

## Which provider?

Three providers are available so that teams can meet data residency and procurement needs.

| Provider | Character | Access to configure |
|---|---|---|
| Claude API | SaaS | `ANTHROPIC_API_KEY` as a masked CI/CD variable |
| Amazon Bedrock | IAM-based access, cross-region options | OIDC from GitLab to AWS, plus an IAM role for Amazon Bedrock |
| Google Cloud's Agent Platform | GCP-native | Workload Identity Federation from GitLab to GCP |

Pick the one that fits your environment. Selecting regional endpoints lowers latency and helps satisfy data-sovereignty requirements while you keep using your existing cloud agreements.

## Which credential for the GitLab API?

Provider access is one step, and project credentials for GitLab API operations are another. The default is `CI_JOB_TOKEN`. The alternative is a Project Access Token (PAT) created with the `api` scope. If you take the PAT route, store the token as a masked variable called `GITLAB_ACCESS_TOKEN`.

A team on AWS heading to production would therefore follow the manual setup, configure OIDC and the IAM role for Amazon Bedrock, and begin with `CI_JOB_TOKEN` unless it prefers a PAT.